**Q: My Claude Code workflow spawns dozens of agents and the progress view is hard to follow. Can the script organize it or print status messages?**

Yes. The body of a dynamic workflow script has more than the three functions that start subagents, `agent()`, `pipeline()`, and `parallel()`. Calling `phase()` groups the agents that come after it under a title in the progress view. Calling `log()` shows a message above the phases. The body can also read the `args` global, which holds input passed when a saved workflow is invoked and is `undefined` if none was given.

While adding these calls, note when mistakes surface: if the body has a syntax error, Claude Code reports it at the time you run the workflow.